To produce the service manual for a new packaging machine, a manufacturer's documentation tool asks Claude for one chapter at a time and pastes the chapters together. The developer would rather get the whole manual from a single request, and nobody needs it immediately.

That is the job of extended output, a beta feature available only on the Message Batches API, which processes Claude requests asynchronously. It is intended for long single-turn responses: technical documentation like this manual, and also book-length drafts, exhaustive data extraction, large code scaffolds, and long reasoning chains.

The developer submits the prompt as a batch request with the `output-300k-2026-03-24` beta header, which raises the `max_tokens` cap from 128,000 to 300,000. The chosen model needs a batches ceiling in the output limits table. Claude Opus 5.6 and Claude Sonnet 5.6 are unsuitable, because requests above 128,000 output tokens fail on them.